**Q: What is The Code Modernization Playbook on claude.com, and who is it for?**

The Code Modernization Playbook is a guide that Anthropic publishes in the resources area of claude.com, with a listed reading time of 34 minutes. It addresses IT and engineering organizations, which it describes as being "at a crossroads" over whether to maintain their legacy systems or upgrade them. Its stated purpose is practical. In Anthropic's words, the playbook "delivers actionable strategies for identifying high-ROI modernization opportunities that align with strategic business objectives." ROI stands for return on investment, so the guide's promise is help with picking out the modernization work that pays back well and that also serves the goals of the business.